Drivers text a parking-garage assistant short questions such as "Which level has chargers?" The developer wants Claude Sonnet 5.5 to begin answering without reasoning first, so he sets the thinking type to `"disabled"`. Now each message fails with a 400 error.

Claude Sonnet 5.5 rejects that type. Adaptive thinking, in which the model decides for itself how much to think, is on by default, and the way to turn off up-front thinking is the lowest setting that the model accepts:

```
thinking: {type: "between_tools"}
```

This setting has a condition: it must be sent at `high` effort or below. Effort is the control for thinking depth, latency, and cost, and its default for Claude Sonnet 5.5 on the Claude API is `high`, which is within the limit. A request that omits the setting gets adaptive thinking.